A technical writer drafts guides in Cowork and edits the docs repository in Claude Code. Her team's Claude plugin is on her account, and she keeps a sticky note of what to type in each place.

For Cowork, the note has two options. She can run a command, a named action in the plugin, by typing:

```
/plugin-name:command
```

She can also describe the task and let Claude load the matching skill, the instructions it follows for that kind of work. Cowork runs the plugin's agents too, which are specialists Claude can delegate part of a task to.

For Claude Code, the note has the form for running a plugin's skill:

```
/plugin-name:skill-name
```

In both forms she substitutes the real names of the plugin and of the command or skill.